Omar, an administrator at a research lab, retires a finished project's space and gets a 409 back. His first assumption is that nothing happened.

With Archive Workspace in the Claude API, a 409 whose `error.details.error_code` is `storage_attached_during_archive` means that the Workspace was archived. The remaining problem is that External Storage was attached to the Workspace while the archive was in progress, and it is still attached.

Detaching it takes a second call to the same endpoint:

```
POST /v1/organizations/workspaces/{workspace_id}/archive
```

The caller of this repeat request needs the `data-controls:external-storage:attach` permission. Omar checks whether his script's caller holds that permission. Since it does not, he asks a colleague who has `data-controls:external-storage:attach` to archive the Workspace again.